**What comes with the Translate Listings for Etsy plugin?**

One connector and five skills. The connector is Makebox, which connects to `mcp.makebox.ai`. The five skills in this Claude marketplace plugin each cover a different translation job for an Etsy seller:

- `choose-languages` helps pick which languages to start with.
- `review-translation` checks an existing translation of a listing.
- `translate-buyer-messages` translates a buyer's message and writes a reply.
- `translate-listing` translates one listing into one or more languages.
- `translate-many-listings` translates several listings into one language.